To give every prospect an email tailored to their company and role, the Enginy plugin in the Claude marketplace relies on AI Messages, which produce the complete email when it is sent. The listing adds that an example with missing data is previewed and that an unsubscribe option goes in. The skill that does this work is ai-message-builder.